**Q: My app sometimes has to tell Claude something that matters for exactly one reply. I don't want to pay for that sentence on every later request. Any option in the Messages API?**

Yes. Append a `role: "system"` message at that point in the conversation and set its `clear_at` field to `"next_user_message"`. That makes it a turn-scoped system message: Claude receives the text for one turn, and afterward the message stays in your history without costing tokens.

```json
{
  "role": "system",
  "clear_at": "next_user_message",
  "content": "Answer this one as a numbered list."
}
```

Turn-scoped system messages are in beta in the Claude Messages API, so the request must carry the `mid-conversation-system-clear-at-2026-08-21` beta header. Place the message right after a `user` turn, and keep sending it unchanged in later requests.